An engineer at a property management company is planning an internal tool for lease documents. Her checklist has several needs: put leases somewhere Claude can use them, ask questions about them, see what is stored, remove expired leases, and collect any charts that Claude's code produces.

The Claude Files API covers each item through four kinds of operation:

* **Upload** sends a file to Anthropic's secure storage and returns a unique `file_id`.
* **Reference** places that `file_id` in a Messages API request in place of the file's content.
* **Manage** offers list, retrieve, and delete operations, which answer what is stored and clear out old leases.
* **Download** fetches files created by skills or the code execution tool.

Download has a limit that matters to her plan. It works for generated outputs such as the charts, and it does not work for the leases she uploaded herself.